Oldest change first is the useful sequence for a nightly import of Claude Academy enrollments, the per-member, per-course records that Claude Enterprise organizations (HIPAA readiness not enabled) read through the Admin API with a `read:academy` key. Read that way, the last record of tonight's import marks where tomorrow's can start. In Anthropic's Python SDK, two arguments produce the sequence, `order_by="updated_at"` and `order="asc"`:

```python
client = anthropic.Anthropic()

for enrollment in client.organization.academy.enrollments.list(
    order_by="updated_at", order="asc", limit=1000
):
    print(enrollment.updated_at.isoformat())
```